`claude-opus-5-6` works as the advisor model in the Claude API advisor tool (beta) only for organizations that meet its data retention requirement. The advisor is the model inside the tool definition that guides the executor model. Naming Claude Opus 5.6, or any other advisor that requires data retention, returns `400 invalid_request_error` when the organization doesn't meet the requirement. Such an organization should define the tool with Claude Opus 5.5:

```json
{"type": "advisor_20260301", "name": "advisor", "model": "claude-opus-5-5"}
```